**Q: I'm new to financial modeling. I have a blank LBO template from a course and a trial balance from a practice set, and I don't know where to begin with either. Can Claude help inside Excel?**

It can handle both. The Claude for Excel add-in (Pro, Max, Team, and Enterprise plans) populates existing templates and also generates new models from a natural language description.

For the template, try: "Populate this LBO template with a $500M purchase price and 6x leverage." For the trial balance, try: "Build a three-statement model from this trial balance."

One caution applies to the template: files from external sources, including downloaded templates, can hide instructions that manipulate the add-in, so use it only with spreadsheets you trust.